**Sending one field of a JSON secret on AWS**

An e-commerce developer keeps a vendor's settings as one JSON object in AWS Secrets Manager. Claude Code sessions need only the `auth_header` field, and he was about to create a second secret holding just that string.

The self-hosted Agent Proxy can pick out the field. In its secrets file, the `material` field names a value's source, here `aws-secretsmanager:<arn-or-name>`. He can give the secret's ARN, or its name in the region that the `AWS_REGION` variable sets. Adding `#<key>` sends one string field of a secret that contains a JSON object:

```yaml
vendor-token:
  material: aws-secretsmanager:vendor-settings#auth_header
  allowed_hosts: [api.example.com]
```

The proxy also needs outbound 443 to the region's Secrets Manager endpoint, or a VPC endpoint for it.